Every entity in a museum developer's extracted graph looks correct, yet several names she expected never appear, and she wonders whether merging duplicates will bring them back.

The sample run in the Claude Cookbook guide "Knowledge graph construction with Claude" (March 23, 2026) showed the same pattern. With `claude-haiku-5-5` extracting and `claude-sonnet-5-5` resolving entities, precision (the share of extracted names that were correct) was perfect, while recall (the share of hand-labeled names found) was lower:

| Document | F1 | P | R | Resolved R |
|---|---|---|---|---|
| Apollo 11 | 0.78 | 1.00 | 0.64 | 0.64 |
| Neil Armstrong | 0.55 | 1.00 | 0.38 | 0.38 |

Entity resolution, which collapses name variants into one canonical node, left recall unchanged for both documents. Apollo 11 still missed columbia, kennedy space center, lunar module eagle and saturn v. Neil Armstrong still missed gemini 8, korean war, nasa, purdue university and united states navy.